# Troubleshooting: the shell cannot find `ant` after a Go install

**Symptom.** You installed `ant`, the Claude Platform CLI, with the command below, but typing `ant` reports that the command isn't found.

```sh
go install 'github.com/anthropics/anthropic-cli/v2/cmd/ant@latest'
```

**Check the prerequisite.** Installing `ant` this way needs Go version 1.22 or later. If your Go is older, upgrade it, or use Homebrew instead with `brew install anthropics/tap/ant`.

**Likely cause.** `go install` writes the binary into the Go bin directory, and that directory may be missing from your `PATH`, the list of directories that the shell searches for commands. The default location is `$HOME/go/bin`. When GOPATH is set, the binary lands in `$GOPATH/bin`. To print the base directory on your machine, run:

```sh
go env GOPATH
```

**Fix.** Append the Go bin directory to `PATH` in your shell profile, such as `.zshrc` or `.bashrc`:

```sh
export PATH="$PATH:$(go env GOPATH)/bin"
```

**Next step.** Once the shell finds the binary, `ant` still needs credentials before it can call the Claude API. Run `ant auth login` to sign in with a Claude Console account. Alternatively, take an API key from the Claude Console and set it as the `ANTHROPIC_API_KEY` environment variable. Either method authenticates the CLI, so you need only one of them.